**Finance wants a cheaper bot, but the bot still gets answers wrong**

Dmitri runs engineering at a furniture retailer. His returns agent on the Claude API mishandles a noticeable share of requests, and the finance team has just asked him to cut its token bill. His instinct is to start trimming prompts this week.

The Claude Cookbook guide "Cost Optimization on the Claude API," published August 9, 2026, puts the work in the opposite order. It advises first getting the agent to actually solve its problem, whether or not the unit economics scale yet, because a team that cannot build a working agent will certainly not build a cost-optimal one. Dmitri should therefore fix the failing returns cases before touching spend. Once the agent works, he builds an eval, measures a baseline, and only then moves on to levers such as prompt caching, input token management and the Batch API.